**Retention period for Claude Tag sessions**, the Enterprise plan setting that deletes inactive Claude Tag sessions in Slack, can be set by two kinds of people. One is an Owner. The other is a member whose custom role sets **Privacy** to **Can manage**. A member whose role sets **Privacy** to **Can view** can see the saved period but can't change it.